# Thumbs-down muting and `@Claude !unmute` in Claude Tag

The thumbs-down button under one of Claude's replies in Slack mutes that thread in Claude Tag. Selecting it also posts a notice that begins `:mute: Claude is muted in this thread`. A muted thread is different from a stuck session. To bring Claude back, @-mention Claude in the thread or send this command there:

```
@Claude !unmute
```